**From a portfolio artifact to a live URL**

A page that Claude built as an HTML artifact can become a real website with its own URL, without programming on the owner's part. The owner asks Claude to set up a new site project from the artifact's code, publish it and report the address when it goes live. Claude can also describe how to make changes to the site afterward. The deployment runs through the user's Netlify connector, which links Claude to Netlify.